Anthropic's Founder's Playbook treats results that don't confirm a startup's original direction as the system working, not as failure. When data doesn't support the current product, it suggests using Claude to work through two options. One is exploring alternative customer segments, since the right audience is often already in the data but underweighted. The other is adjusting the value proposition through onboarding, messaging or core feature emphasis, which can potentially fix the problem without changing what was built. Founders should also stay open to a more fundamental change.